A user who wants a classic Claude Cowork project out of the interface, without touching the files and folders on the computer that relate to it, can archive the project. Those files and folders stay as they were. The project's metadata disappears from the UI while remaining in place locally, so archiving is not a way to delete local data.